**Regenerating a huge document from scratch every time it hits the limit**

*When Claude runs out of room halfway through a long report, my script throws the output away and asks again. Does the Claude API have something less wasteful?*

Resumable Messages, a beta feature of the Claude API, covers this case. It lets a single assistant turn stretch across several requests. When a long response has to stop, the API can pause the turn and return a resumption token, and a later request that carries the token lets a supported model, such as claude-opus-5-6, pick up where it stopped. You get the remainder of the same report, not a fresh one. The feature is meant for long responses, so a short response might come back without a token.